Pointing an existing rule-to-workspace link at a different workspace, or at a different federation rule, is not an in-place edit in the public beta Anthropic Terraform provider. Such a change destroys the resource and re-creates it. The reason lies in the two required String arguments, `workspace_id` (the tagged ID of the workspace the rule is enabled for) and `federation_rule_id` (the federation rule's ID), since both force replacement when changed. These are the required arguments of `anthropic_federation_rule_workspace`.

```terraform
federation_rule_id = anthropic_federation_rule.example_federation_rule.id
workspace_id       = "wrkspc_01AbCdEfGhJkLmNpQrStUvWx"
```